A market researcher who uses Claude Desktop's Chat reports that web search has gone. A colleague sees the same in Cowork, and a developer sees it in the Code tab. The only recent change was on the company's Claude apps gateway, where the administrator moved Claude Code settings under a policy's `code` key.

The change is the cause. In a gateway policy that has a `desktop` key, a `code` block holding settings turns off the WebSearch tool in Cowork, Chat, and the Code tab. A policy of this shape triggers it:

```yaml
managed:
  policies:
    - match: {}
      code:
        availableModels: [claude-sonnet-4-6]
      desktop: {}
```

Nothing here mentions search, and the effect reaches beyond the Code tab. An administrator planning to add `code` settings should expect the Claude Desktop users matched by that policy to lose WebSearch in all three places.